Working in VS Code, a freelance web developer approves a request from Claude Code and wonders where that choice will be stored. He juggles several client projects and wants some approvals to last only for today's work, while others should apply everywhere.

The VS Code extension in Claude Code 2.1.3 added a clickable destination selector for permission requests. A permission request is the prompt that asks the user to approve an action, and the selector lets him choose where the resulting setting is saved. It offers four destinations: this project, all projects, shared with team, or session only. For an approval meant only for the current session, he clicks the selector and picks session only. For one meant to follow him across clients, he picks all projects.